# How to go from strategy notes to a brief and kickoff deck in Claude Cowork

These steps follow "Build a campaign brief", a marketing use case from Claude Academy that takes about 10 minutes in Claude Cowork. You finish with a formatted campaign brief and a short deck for the kickoff meeting.

**1. Connect your tools.** Add one connector for each tool that you want Claude to use. Working directly with your systems makes Claude more powerful, and permissions and access remain under your control.

**2. Gather the files.** Drag your strategy notes, brief template and brand guidelines into a single folder on your computer. For example, a folder `Campaigns / Spring-Launch` could hold `strategy-notes.docx`, `brief-template.docx` and `brand-guidelines-2026.pdf`.

**3. Grant access.** In the Claude desktop app, give Claude access to that folder. It becomes the working folder, meaning the place that Claude reads from and also writes to.

**4. Send the prompt.**

```
Turn the strategy notes into a formatted campaign brief: objective, audience, key message, channel plan, timeline, and success metrics. Then build a short deck from the brief to walk the team through at kickoff. Keep the voice consistent with our brand guidelines.
```

**5. Collect the results.** Claude saves the brief and the deck into the working folder, beside the files they were built from.

If new campaigns come up regularly for you, take one more step and create a project from the parent `Campaigns` folder. The brief template and your brand voice then stay attached.